**`/terminal-setup` and WSL image fixes in Claude Code 2.1.157**

`/terminal-setup`, a Claude Code slash command, was changed in version 2.1.157 to disable GPU acceleration in the integrated terminals of VS Code, Cursor and Windsurf. The purpose was to prevent garbled-text rendering. The release also addressed images on WSL: it fixed image paste through the `alt+v` keybinding, fixed screenshot paste on Windows 11, and added support for dragging images from Windows Explorer.